The `systemPrompt` option in the Claude Agent SDK injects context into an agent directly, with no `CLAUDE.md` file involved. It is one of two routes for giving an agent background such as project conventions. The other is `CLAUDE.md`, the markdown instructions file loaded from the filesystem through the setting sources option. `CLAUDE.md` is the one to pick when interactive Claude Code sessions and SDK agents should share the same context.